`schwab-as-list-alert-details` is the one Schwab tool that changes something as well as reading, according to the Schwab read rules in Anthropic's Claude for Financial Advisors plugin. It marks each alert it returns as viewed in the advisor's Schwab alert inbox, in the advisor's name. The rules tell Claude never to call it to fill a field. Claude may call it only when the advisor asks what an alert says, and must first tell the advisor that reading the alert marks it as viewed.